**What does the results link for a Claude batch look like?**

On the Claude API, the Message Batch object has a `results_url` field. In the example response for creating a batch, it's the batches path followed by the batch's `id` and `/results`, giving the form `https://api.anthropic.com/v1/messages/batches/{batch id}/results`. For the batch `msgbatch_013Zva2CMHLNnXjNJJKqJ2EF`, the value is:

```
https://api.anthropic.com/v1/messages/batches/msgbatch_013Zva2CMHLNnXjNJJKqJ2EF/results
```

The link points to a `.jsonl` file with the results of the batch's requests. The field is a string or null, and it's specified only once processing ends. Results in that file aren't guaranteed to follow the order of your requests, so match them up with `custom_id`.